**Worked example: the first Quality Register for a site**

Suppose a user of the Claude for Manufacturing plugin runs `ncr-writeup` for a site named Fairview, and no Quality dashboard exists yet. The steps below follow the plugin's `live-dashboard.md`.

The Quality dashboard's fixed title is `<Site>: Quality Register`, so here it is `Fairview: Quality Register`. It stores `ncrs` records per `contracts/quality-register-record.md`. The skill `root-cause-capa` also publishes it, as does `inspection-to-capa`, which runs both skills.

**Search.** The skill checks the `## Dashboards` line on the Open work page and finds no URL. It then calls `Artifact` action `list` and looks for the exact title, which is also absent.

**Create.** It makes an `Artifact` publish with the HTML file, `capabilities: {db: {}}` and the fixed `title`. The call returns a URL.

**Save the link.** Using `put --block "Dashboards" --entry "<title>"`, the skill writes one line and leaves other lines and blocks as they were:

```
## Dashboards
- Fairview: Quality Register — https://claude.ai/artifact/…
```

The same command would replace that line if a later run had to create a new dashboard. Had the Open work page been unwritable in this session, the skill would report the URL and say that the link was not saved and why. The next run could still locate the dashboard by its title.

**Show it.** The skill calls `open` on the dashboard so that the person sees the register instead of the Open work page.

**Report.** The word "updated" is allowed only when the publish call returned a URL in the same run, and the reporting line names the dashboard and that URL. A publish that was only intended, only attempted or done yesterday does not count, because plant staff stop checking once they read "updated."